A wedding photographer's studio shares a Slack channel with its album printer. The studio manager, Ines, has been relaying the printer's questions to Claude because she assumes it only listens to her own staff and that only they see its replies.

Both assumptions are wrong by default. In a Slack Connect channel, one shared with another company, where Claude Tag is turned on, people from the other company can talk to Claude themselves. They mention `@Claude` or reply in a thread Claude is part of, and Claude answers them. Everyone in the channel, the printer's staff included, can read what Claude posts.

Claude is on in such a channel when **How should Claude work in channels with guests** is **Channel only** or **Full access**. On the Enterprise plan, an Owner can limit who uses it with the **Restrict to roles with Claude Tag access** toggle.